**Internal help desk thread: "Which credential goes where in C#?"**

**Ines (reporting team):** I'm wiring a nightly job to the Claude API with the Anthropic C# SDK. I have an access token issued by Workload Identity Federation. Do I paste it into `ApiKey`?

**Karl (platform team):** Use `AuthToken` for that. `AnthropicClient` has two properties for credentials you pass yourself. `AuthToken` is meant for access tokens like yours, and `ApiKey` is meant for a Developer API key.

**Ines:** My colleague's version sets neither property and still runs. How?

**Karl:** The client can locate a credential without those options, either from a CLI sign-in or through Workload Identity Federation. Only when it ends up with no credential at all does the API answer with a 401 error.

**Ines:** And if the machine has a sign-in and I also set a property?

**Karl:** Then several sources are in play, and the SDK's credential precedence determines which of them is used. Look that ordering up before relying on either one.

**Ines:** Plan B is our service account key, like this:

```csharp
using Anthropic;

AnthropicClient client = new() { ApiKey = "my-anthropic-api-key" };
```

**Karl:** Check the key's scope first. A personal or service account key that is scoped to the organization needs the workspace named on the request: put the workspace ID in the `anthropic-workspace-id` header. The C# SDK has a per-request option for choosing the workspace.

**Ines:** Ours is organization-scoped, so I'll add the workspace ID if we go that way. Closing the ticket.